**Custom tools defined in the request: the only async calls**

A custom tool is one that the application defines in the `tools` array of a Claude API request. Only calls to such tools can be async: answered first with a `tool_result` whose `status` is `running`, then with a late result when the work finishes. The definition must be present in the current request. When a request no longer defines the tool, its call can't be async. The definition stays in every later request of the conversation, even after the call has ended, or the request returns a 400 error. Async tools also need a model that supports them.